**Is there a Claude Sonnet 5 tool meant for working inside webpages?**

*Hi! My agent's whole job happens on websites. I only know about computer use, so I was going to reach for that. Is there anything aimed at the web specifically?*

There is. Claude Sonnet 5 supports the browser use tool, which is intended for tasks inside webpages. Its identifier is:

```text
browser_toolset_20260801
```

The model supports it in addition to computer use, which Claude Sonnet 5 offers through `computer_toolset_20260801` and `computer_20251124`. The browser and computer toolset names share the `20260801` suffix, so check the prefix when you copy one. For an agent whose work takes place within webpages, `browser_toolset_20260801` is the one that matches that description.